The Claude Console, when opened by signing in through the AWS Console, is scoped to your Claude Platform on AWS organization, the Anthropic organization tied to your AWS account. In that state the console displays an **Account managed by AWS** indicator, located in the bottom-left of its sidebar.